**Q: After I upgraded the Anthropic Ruby SDK, `client.beta.files` and `client.beta.skills` started returning different objects. Aren't those still tied to the dated beta headers?**

Not since version 1.67.0 (2026-08-27). That release of anthropic-sdk-ruby stopped sending `files-api-2025-04-14` from `client.beta.files` and `skills-2025-10-02` from `client.beta.skills`. Both beta resources now return the same shapes as the generally available `client.files` and `client.skills`. Their model classes carry a `Beta` prefix and live under `Anthropic::Beta`.

The older beta shapes have not disappeared from the API itself. A raw HTTP request that still includes one of those two headers keeps receiving the beta shape, so a hand-written request and an SDK call can return differently shaped Files or Skills responses.